**One total for the whole range, rounded to the hour**

A Claude Enterprise organization that wants a user's cost summed over an entire period, with no daily or hourly split, gets that from the legacy per-user cost report by default. Both ends of the period are rounded down to the hour before aggregation, so a `starting_at` of 14:20 UTC is treated as 14:00, and an `ending_at` of 18:50 UTC is treated as 18:00. This is how `GET /v1/organizations/analytics/user_cost_report` behaves whenever the `bucket_width` query parameter is absent.